**Reading a plugin's file tree before upload**

Three paths in a plugin's file tree predict how it will be classified. A `.lsp.json` at the root is taken as a Language Server Protocol server. Anything inside a `workflows/` folder at the root is taken as a workflow, a script Claude Code can run. A `monitors/monitors.json` file is taken as a monitor, a background command that stays running through a session. One of them is enough for the Claude Enterprise Plugins API to report `reach: privileged` on a version that is not `remote`.